**Failure handling as it applies to files in Inference hooks**

The **Failure handling** setting of Claude Enterprise Inference hooks, where file checks are in beta, also governs files when the AI security server can't deliver a verdict. **Block the request** refuses the file, and **Allow the request** lets it proceed. Two exceptions exist. In some failures a file can be refused under either setting, even with file checks off. And if Anthropic can't read whether the organization may use Inference hooks, a file proceeds unchecked under **Block the request**, and the organization's size limit doesn't apply.